**`custom_id` outlasts any reordering**

`custom_id`, the unique label set on each request when a batch is created with Claude's Message Batches API, comes back on that request's result line. It matters because results can be returned in any order. A batch submitted as `my-first-request` followed by `my-second-request` may list `my-second-request` first in its results file. Always match a result to its request through `custom_id`, as in this Python SDK example:

```python
import anthropic

client = anthropic.Anthropic()

by_id = {}
for result in client.messages.batches.results("msgbatch_01HkcTjaV5uDC8jWR4ZsDV8d"):
    by_id[result.custom_id] = result.result
```